Why rerun a model comparison that Anthropic has already published? A task that is publicly available may have been seen during training, and such exposure can inflate a score or alter a cost by unequal amounts for different models and settings. A ranking on a public benchmark may therefore not carry over to your workload. For this reason the Claude Platform page "Optimizing for cost and intelligence" presents its results as guidance to be confirmed on the tasks you actually run.